**Prompt caching: what it fixes and what spoils it**

Prompt caching on the Claude API reduces the cost of a system prompt and tool definitions that are identical from request to request yet billed in full each time. Automatic caching is tried first, before any explicit breakpoint, which is a marker set by hand at the end of the content to be cached. The cache holds only while everything above the breakpoint stays static. A value that varies per request spoils it if placed there, and such content belongs in the user turn.